**A colleague said that removing the block Claude Code puts at the top of the system prompt improves caching on the Anthropic API. True? And how do I remove it?**

That block is the attribution block, which carries the client version and a prompt fingerprint. Setting `CLAUDE_CODE_ATTRIBUTION_HEADER` to `0` makes Claude Code omit it from the start of the system prompt:

```bash
export CLAUDE_CODE_ATTRIBUTION_HEADER=0
claude
```

Your colleague is mistaken about the benefit for your connection type. On a direct connection to the Anthropic API, caching is unaffected whether the block is present or not. The removal isn't always complete either: in some direct-connection setups, Claude Code keeps the block on the classifier requests it sends in auto mode, even with the variable at `0`.